**Q: I already log-normalized my single-cell data in scanpy, so it should be ready to hand to an scvi-tools model, right?**

Not in that form. The data preparation reference in the scvi-tools skill of Anthropic's Bio-Research plugin (GitHub repository anthropics/knowledge-work-plugins) lists three key requirements for preparing an AnnData object, the `adata` container that holds the data, for scvi-tools models. The first is raw counts, not normalized values. The second is highly variable gene selection. The third is a proper `setup_anndata()` call, which registers the data for the model. Normalized values fail the first requirement, so you need to locate or restore the raw counts before doing the other two steps. The reference calls proper data preparation critical for scvi-tools.